Yusuf, a microbiologist, re-explains his project to Claude in every new chat, falls behind on new papers, and can't tell whether a newly released model is any better for his tasks.

Claude Academy's AI Fluency for Scientists (beta) course addresses all three. Learners build a workspace where Claude already knows their research, an agent that finds new papers in their field and reports every week, and a five-task benchmark that shows whether a new model is better at their work.

By the end, Yusuf would also know how to get help analyzing sensitive data without sharing the data, how to ask for answers he can check with the code, assumptions and sources shown, and how to hand off a whole workflow and test whether he can trust the result. The course is for working life scientists and needs no prior AI experience.